**Identifying the server in redirects to Claude**

Each time a connector's authorization server redirects back to Claude, the redirect has to carry the server's issuer identifier, equal to the `issuer` in its metadata. RFC 9207 defines the parameter for this, named `iss`. The requirement is one of the items to build for express admin setup in Enterprise Managed Auth, a feature of Claude Team and Enterprise plans. In addition, the metadata needs the value `true` in `authorization_response_iss_parameter_supported`.